**Glossary: terms for automatic prompt caching on the Claude API**

**Breakpoint.** A position in a Claude API prompt up to which the rendered prefix (`tools`, then `system`, then `messages`) is cached. One request has 4 breakpoint slots.

**Explicit marker.** A `cache_control` field that the developer attaches to a particular content block, creating a breakpoint there.

**Automatic caching.** The mode enabled by a `cache_control` field at the top level of the request, outside every content block:

```json
"cache_control": {"type": "ephemeral"}
```

The resulting breakpoint occupies one of the 4 slots. Its TTL (cache lifetime) is 5 minutes unless the field also carries `ttl: "1h"`.

**Moving breakpoint.** The behavior that suits automatic caching to multi-turn chat. The system picks the last cacheable block, and as turns are appended the breakpoint advances with them. Application code never has to add or relocate markers, which is why automatic caching is the default choice for conversations.

**Backward walk.** What happens when the final block cannot take a breakpoint. The system steps back to the closest block that is eligible. If no such block exists, the request goes uncached. Neither outcome raises an error, so the `usage` fields `cache_creation_input_tokens` and `cache_read_input_tokens` are where the result shows up.

**No-op case.** A request whose last block already has an explicit marker with the same TTL as the top-level field. Automatic caching adds nothing there. With mismatched TTLs on that last block, the API answers with a 400 instead.

**Availability.** Support for automatic caching depends on the model and the platform. An unsupported one rejects the top-level field, leaving explicit markers on content blocks as the only way to cache.